Sofia runs Claude Code headless in a script that connects to several slow MCP servers, the servers that supply extra tools. Each run waits before its first turn, and now and then a response stalls before any text arrives and then finishes more slowly than usual.

Two improvements in Claude Code 2.1.144 apply to her setup. For SDK and headless use, the MCP pre-wait now overlaps startup instead of blocking before the first turn, which the release put at up to 2s faster with slow MCP servers. For the rare stalls that happen before a response begins streaming, Claude Code now retries streaming once, where it previously fell back to a slower non-streaming request. Both changes arrived with version 2.1.144.